`voyage-multimodal-3` is the previous generation of Voyage AI's `voyage-multimodal-3.5`. It vectorizes interleaved text and content-rich images, such as screenshots of PDFs, slides, tables, and figures. The model has a context length of 32,000 tokens and a single embedding dimension, 1024. Like the newer multimodal model, it is called with `multimodal_embed()` instead of `embed()`.